**Passing the AWS session token when updating an agent**

An AWS session token travels separately from the access key ID and secret when curl updates a Managed Agents agent (beta) on Claude Platform on AWS. The key pair goes in `--user`, while the token, read from `$AWS_SESSION_TOKEN`, gets a request header of its own on the Update Agent call:

```bash
-H "x-amz-security-token: $AWS_SESSION_TOKEN"
```

That header's name is `x-amz-security-token`.